**Q: Which permission options exist for a memory tool on Bedrock Managed Agents?**

A memory tool's `permission_policy` in Claude Managed Agents on Amazon Bedrock is one of three policy types: `BetaManagedAgentsAlwaysAllowPolicy`, `BetaManagedAgentsAlwaysAskPolicy` or `BetaManagedAgentsAutoPolicy`. The field is the permission policy for tool execution.

The same three choices appear in two places. One is `BetaManagedAgentsMemoryToolConfig`, the configuration of a specific memory tool with every default filled in. The other is `BetaManagedAgentsMemoryToolConfigParams`, the override for a specific memory tool, where the field is optional, can be null, and overrides the `default_config` setting for that tool.